An office manager at a translation agency keeps a folder for each software vendor. For Anthropic, whose Claude for Work product the agency uses, the folder held only a screenshot of a web page naming some standards. She wanted the actual documents and didn't know where to ask.

Anthropic's Trust Portal is the place for this. It provides more information about Anthropic's compliance credentials, and it is where people request copies of Anthropic's compliance documentation.

Before visiting, she can note which credentials Anthropic maintains for commercial products such as Claude for Work and the Anthropic API: a HIPAA-ready configuration (BAA available), ISO 27001:2022 for Information Security Management, ISO/IEC 42001:2023 for AI Management Systems, and SOC 2 Type I & Type II. She then goes to the Trust Portal and requests copies of the documentation.